**One PHP script for the Claude API, annotated part by part**

The script below asks Claude Opus 5.6 for a definition and prints the first piece of text in the reply. It uses Anthropic's official PHP SDK, which Composer installs together with Guzzle:

```bash
composer require "anthropic-ai/sdk" "guzzlehttp/guzzle"
```

```php
use Anthropic\Client;

$client = new Client();                                  // (1)

$message = $client->messages->create(                    // (2)
    model: 'claude-opus-5-6',
    maxTokens: 16000,
    messages: [
        ['role' => 'user', 'content' => 'Define the word "estuary".'],  // (3)
    ],
);

foreach ($message->content as $block) {                  // (4)
    if ($block->type === 'text') {
        echo $block->text;
        break;                                           // (5)
    }
}
```

**(1)** The parentheses are empty on purpose. `Anthropic\Client` finds its own credential: `ANTHROPIC_API_KEY` in the environment, or another configured one such as a profile from `ant auth login`.

**(2)** `$client->messages->create()` sends the request. Its inputs are PHP named arguments: `model:` selects the model, `maxTokens:` carries the token limit, and `messages:` holds the conversation.

**(3)** Even a single question goes inside an outer array. Each entry in that array is an associative array with a `role` key and a `content` key.

**(4)** The reply is not one string. `$message->content` is an array of content blocks, and the blocks can be of different classes, among them `TextBlock`, `ToolUseBlock` and `ThinkingBlock`. The `if` lets only text blocks reach the `echo`.

**(5)** This line decides how much is printed. With `break;` the loop ends after the first text block. Deleting it makes the loop continue and print each text block that the reply contains.